**Web search in Claude for Government**

Web search in Claude Desktop on Claude for Government is a built-in capability that needs no separate connector. Anthropic operates it inside the Claude for Government FedRAMP High boundary. The search provider's API is the one case where traffic egresses that boundary, and Anthropic has a zero-data-retention agreement with the provider. Search isn't enabled until an administrator acknowledges a disclosure about this data flow, which happens when enabling the **Web search** card on the Config page. This search path is specific to Claude for Government.